Describing a fallback in the Claude API's beta Messages API involves several object types, each with its own job. A single hop of a fallback transition is identified by `BetaFallbackInfo` (it carries a `model` field) or by `BetaFallbackInfoParam`. A decline for policy reasons by the `from` model is what `BetaFallbackRefusalTrigger` signals. For a request that presented a `fallback_credit_token`, the outcome of that token appears in `BetaFallbackCreditUsage`.